Mei's startup has been acquired, and she points her Terraform configuration at the parent company's Anthropic organization by changing both the ID and the credentials. The run halts with `Resource belongs to another organization`.

This is the expected behavior of the Anthropic Terraform provider when `organization_id` and the credentials are changed to another organization, since a resource can't move between organizations.

The check has gaps that Mei should know about. The provider can't perform it when `organization_id` is `unchecked`, for RBAC groups and their members, or for a resource that an earlier version created and nothing has updated since. In those cases Terraform can plan to create the resource again in the new organization. To complete the change, Mei recreates resources there, or removes them with `terraform state rm` and imports ones that already exist.